**Reading our proxy logs, which URLs correspond to memory store traffic, and is there a command-line equivalent?**

Look for paths under `/v1/memory_stores`, the root of the raw HTTP API for Claude Managed Agents memory stores. The routes include:

```
POST   /v1/memory_stores
POST   /v1/memory_stores/{memory_store_id}/archive
GET    /v1/memory_stores/{memory_store_id}/memories
POST   /v1/memory_stores/{memory_store_id}/memories/{memory_id}
GET    /v1/memory_stores/{memory_store_id}/memory_versions
```

That is a selection, not the full route table. On the command line, the counterpart is `ant beta:memory-stores ...`. The feature is in public beta, and these requests use the `agent-memory-2026-07-22` beta header. Sending `managed-agents-2026-04-01` alongside it on a memory store request returns a 400. Attaching a store to a session is a session call, so that request still uses `managed-agents-2026-04-01`.